Keep, replace or merge: a Claude Managed Agents (beta) agent's multiagent settings meet one of these fates on each update, and the request decides which. A level-by-level merge happens only when the stored block and the block sent are both `multiagent_20261001`, and in that case no object may be sent without its `type`. A full replacement follows from changing the type. Nothing changes when the request omits the block. These rules govern the `multiagent` field of `agents.update()`.